**Starting a Claude Managed Agents session in Python**

*Have an agent and an environment. What's the call to start a session? Just the agent id?*

The `agent` argument in the MongoDB Atlas fraud-review cookbook is a small dict, not a bare id string. It carries a `type` of `"agent"` along with both the agent's `id` and its `version`. The environment is referenced by its id alone, through `environment_id`. This is the Python SDK call for Claude Managed Agents, under `client.beta`:

```python
session = client.beta.sessions.create(
    agent={"type": "agent", "id": agent.id, "version": agent.version},
    environment_id=environment.id,
    title="Fraud review",
)
```

The `agent` and `environment` objects come from earlier calls to `client.beta.agents.create` and `client.beta.environments.create`. The session provisions the sandbox, and `session.id` identifies it in later calls such as sending events.